`status`, `previous_status`, and `review_date` are not always present on an `org_security_control_attestation_updated` activity, the record of a Security posture attestation change in the Activity Feed of Anthropic's Compliance API. `status` is absent if the attestation was cleared. `previous_status` is absent if `action` is `attested`. `review_date` is absent if the attestation was cleared or was saved with no end date. A missing key and a `null` value should be handled alike, as in this Python code, where `activity` is the parsed JSON object and both cases give `None`:

```python
status = activity.get("status")
previous_status = activity.get("previous_status")
review_date = activity.get("review_date")
```